A moving company's inventory estimator had a call refused on Tuesday afternoon, and the developer of the tool is drafting a note to Anthropic. So far the draft gives only the mover's business name and a rough time.

Two identifiers belong in that note. The first is the request ID of the refused request. The second is the ID of the Claude Platform user profile that the request carried, the `uprof_` value created for this end customer. Include both when asking Anthropic about the refusal.

Checking the profile first with `GET /v1/user_profiles/{id}` may explain things, since an open restriction or ban lets Anthropic refuse requests carrying that ID. Even when `enforcement_status` is `unrestricted`, though, a refusal can have a reason those fields don't show. Logging the request ID beside the profile ID on each failure keeps both at hand.